# Five mistaken beliefs about workspace permissions on Claude Platform on AWS

Access to Claude Platform on AWS is controlled by AWS IAM actions in the `aws-external-anthropic` namespace, whose resource type is `workspace`. Each belief below is followed by its correction.

**"Every action can be narrowed with a workspace ARN."** `aws-external-anthropic:CreateWorkspace` and `aws-external-anthropic:ListWorkspaces` are account-scoped operations. A workspace ARN on either one has no effect, so they are granted with `"Resource": "*"`.

**"Workspaces can be changed only through the Admin API."** The AWS Console can create, update or archive a workspace too. So can the Claude Console, for a user who has the Admin role.

**"Once batches and uploads are denied, the principal can simply call `POST /v1/messages`."** On a workspace that handles Zero Data Retention (ZDR) data, denying `CreateBatchInference` and `CreateFile` does leave synchronous inference available. Available is not the same as granted, however. A Deny-only policy gives no permissions, and the principal needs a separate Allow policy to run inference.

**"Denying `CreateFile` locks files down completely."** That Deny blocks creation and nothing more. Where the workspace must never hold files, also deny `aws-external-anthropic:GetFile`, `aws-external-anthropic:ListFiles` and `aws-external-anthropic:DeleteFile`. `GetFile` authorizes downloading file content as well as reading metadata.

**"Denying `CreateBatchInference` covers batches as a whole."** Four further batch actions stay undenied. Where the workspace must never hold batches, add `aws-external-anthropic:GetBatchInference`, `aws-external-anthropic:ListBatchInferences`, `aws-external-anthropic:CancelBatchInference` and `aws-external-anthropic:DeleteBatchInference` to the Deny.